An immunoassay scientist has plate results and needs a plain table she can upload to her lab's LIMS (laboratory information management system). Anthropic's instrument-data-to-allotrope skill, in the bio-research plugin, includes an illustrative usage example for this request, in which the user says: "Convert this ELISA data to a CSV I can upload to our LIMS".

In the example, Claude parses the plate reader data and generates a flattened CSV, the skill's 2D tabular alternative to full Allotrope Simple Model (ASM) JSON. The columns are `sample_identifier`, `well_position`, `measurement_value`, `measurement_unit`, `instrument_serial_number`, `analysis_datetime` and `assay_type`. Claude then validates the file against common LIMS import requirements.

In a flattened CSV, each measurement becomes one row with its metadata repeated. The skill lists this format as best for quick analysis, Excel users and systems without JSON support.